An architecture firm wants Claude to consult its drafting standards anywhere in Slack. A developer has begun looping over dozens of channels to grant the same access to each.

One workspace-level attachment replaces the loop. The standards live in a Claude Tag Bundle, a named set of access with an ID that starts with `capp_`. Attached to a Slack workspace, it reaches the workspace's channels, public ones included. Get the workspace's `slws_` ID from List Slack Workspaces, then send a Slack workspace target with the Python SDK:

```python
client = anthropic.Anthropic()

target = client.beta.organization.claude_tag.bundles.targets.create(
    "capp_011CZkZjLP1cWxj5EtMmdgbq",
    target={
        "type": "slack_workspace",
        "slack_workspace_id": "slws_011CZkZnWa7xPc3uJfZe5LgT",
    },
)

print(target.id)
```

Only a workspace that is set up for Claude Tag has such an ID. The Claude Tag API is a beta limited to Claude Enterprise organizations, and this change requires an Enterprise Admin API key with the `write:claude_tag` scope.